The Orshot connector extends beyond rendering into social publishing and automation. With it, Claude can draft, schedule and publish social posts. It can learn the best time to post from the user's own engagement data, and it can read back reach and engagement analytics. Claude can also build and run automation workflows that keep producing content on a schedule.